**In `browser_state`, I only need to list the tabs that changed since the last call, correct?**

That's a misreading: `tabs` is not a delta. In the Claude API's browser use tool (`browser_toolset_20260801`), `browser_state` is the content block that reports tab state, and its `tabs` array is the full inventory of tabs open after the call, changed or not.

```json
{
  "type": "browser_state",
  "tabs": [
    {
      "tab_id": "tab-1",
      "title": "Documentation",
      "url": "https://example.com/docs",
      "active": true
    },
    { "tab_id": "tab-2", "title": "Pricing", "url": "https://example.com/pricing" }
  ]
}
```

The array may be empty. Whenever it holds any tabs, exactly one entry must carry `"active": true`, as `tab-1` does here. A non-empty list with no active entry, or with two, breaks that rule.